To read the whole system prompt that a Claude Code session sent, rather than the 500-character `system_prompt_preview` span attribute, look in your OpenTelemetry data for the `claude_code.system_prompt` event. You get one when a distinct system prompt is first sent in the session, and another following compaction. Anything past the content limit, which defaults to 60 KB, is cut off. The event depends on `OTEL_LOG_USER_PROMPTS=1` and on detailed beta tracing, turned on by `ENABLE_BETA_TRACING_DETAILED=1` together with `BETA_TRACING_ENDPOINT`. That mode suits debugging, not production, and requires organization allowlisting in interactive CLI sessions.